**The "Initialize deployment workflow" example command**

"Initialize deployment workflow" is the first command in the state-carrying workflow example of `advanced-workflows.md` (command-development skill, Anthropic's plugin-dev plugin for Claude Code). It declares `allowed-tools: Write, Bash(git:*)` and reads git data inline, using the exclamation-mark-and-backtick syntax that executes Bash:

```markdown
---
description: Initialize deployment workflow
allowed-tools: Write, Bash(git:*)
---

Current branch: !`git branch --show-current`
Latest commit: !`git log -1 --format=%H`
```

The state is saved to `.claude/deployment-state.local.md`, whose YAML frontmatter has the fields `initialized`, `branch`, `commit`, `timestamp` and `status`.